**Keeping sessions alive through a runner restart in Claude Code**

An operator restarting a Claude Code self-hosted runner may want its current sessions to continue for a while instead of being shut down at once. By default, the runner begins its graceful shutdown, called a drain, on the first stop signal. Postponing that drain for a chosen number of minutes is the job of `--defer-shutdown-max-min <n>`, where `n` is the upper limit in minutes. Runners must be on Claude Code v2.1.238 or later to use it. Self-hosted environments, which these runners belong to, are a public beta for Team and Enterprise plans.